`versions.md` is a reference file under the `build-mcp-server` skill of the mcp-server-dev plugin, which lives in Anthropic's claude-plugins-official GitHub repository. Titled "Version pins", it gathers every version-sensitive claim in one table with three columns: the claim, where it is stated, and when it was last verified. Anyone updating the skill is told to check these entries first. The table lists six pins, and each one carries the last-verified date 2026-03.